Gareth sells for two regional brands and wants another number available as the one customers see when he phones them. His company's systems analyst, Priya, must change this for him alone within Zoom Phone.

She needs the user-level path for customized outbound caller ID phone numbers in the Zoom Phone API:

```
/phone/users/{userId}/outbound_caller_id/customized_numbers
```

Three methods work on it, according to the endpoint inventory in the partner-built Zoom plugin for Claude. `GET` lists the user's numbers (`listUserCustomizeOutboundCallerNumbers`), `POST` adds numbers (`addUserOutboundCallerNumbers`), and `DELETE` removes them (`deleteUserOutboundCallerNumbers`). Priya puts Gareth's ID in `{userId}`, lists what is there and sends `POST` to add the second brand's number. The same ending, `outbound_caller_id/customized_numbers`, also appears under `/phone/sites/{siteId}` for a phone site and directly under `/phone` for the account, so the prefix determines whose numbers she changes.